A token may succeed on some Zoom APIs or for some users while Phone endpoints report that the product is not enabled. To diagnose this, check whether the target users really hold a Zoom Phone entitlement, whether the caller or admin context is permitted to access account-level Phone resources, and whether the Server-to-Server OAuth token request included `account_id` and produced a token from the expected account. The Zoom plugin for Claude (anthropics/knowledge-work-plugins) gives these checks for codes `2013`/`2031`, "Zoom Phone Has Not Been Enabled".